**Optimistic locking in a FHIR API**

For optimistic locking, a FHIR client sends an ETag value with its request, and the server answers `412 Precondition Failed` when the value is a mismatch. The value goes in the If-Match header, as in `If-Match: W/"1"`, following the `W/"{versionId}"` form of the ETag header the server returns. This conditional operation is described in the fhir-developer skill, the FHIR API development guide in Anthropic's Claude for Healthcare plugin.